Account-bound thinking ties each Claude Fable 5.2 or Claude Mythos 5.2 thinking block, a piece of the model's reasoning, to its origin. The block works in the account that produced it and in any account linked to that one, and nowhere else. Sending it from some other account doesn't cause a failure. The API removes the block so that it never reaches the model, and the request completes successfully without it.